**Is there a tool that scans my prompts for outdated instructions?**

Anthropic added a command for this to the claude-api skill. In Claude Code, run it against your prompts, skills or tool descriptions:

```
/claude-api prompt-audit
```

The audit watches for prompting anti-patterns, instructions such as verification rituals, emphasis boosters or contradictory rules that hobble frontier Claude models and can raise costs. Its reach is anything in your working directory. That includes application code that calls the Claude API, and it also includes Claude Code's own configuration, such as CLAUDE.md or skills.